# Test plan for a Resumable Messages request builder

These tests cover a module that takes a stopped Claude API response and builds the resuming request, which is the follow-up call that carries the appended blocks and the resumption token. The module uses the Resumable Messages beta with the header `resumption-2026-10-08`.

**Test 1: permitted differences.** Compare the original and resuming requests while ignoring the appended blocks and the token. The builder accepts differences in `thread`, `service_tier`, `server_timeout_minutes`, `stream`, `max_tokens`, `cache_control`, the `thinking.block_binding` setting and the `mcp_servers` authorization tokens.

**Test 2: thread continue requests.** The builder refuses to modify the top-level `cache_control` value on this kind of request.

**Test 3: frozen content.** Any edit to another field, a beta header, the user profile or a complete block fails the test. The fixtures allow the latest `container` ID, plus the changes permitted for use with other features and for refusals and fallback.

**Test 4: key order.** Send this `tools` stand-in through the project's serializer and database, then assert that `b` still precedes `a`:

```json
{"b": 1, "a": 2}
```

Repeat with real `tools` and `output_config` values. Libraries and databases that reorder keys can cause `resumption_request_changed`.

**Test 5: nothing to resume.** The builder must cope with responses that have no token. Fixtures include a compaction request, which never receives one, and a response whose resuming request would overflow the context window or the request size limit, which doesn't either. Add a short response, since it might lack a token. Other conditions can also prevent a token, so the builder checks for one on every stop.